Before her integration touches the live organization, Fatima, a QA engineer at an online retailer, wants a mock reply for the step that links a Claude workspace to a trace collector. So far she has been stubbing it with an empty object.

That step calls the Claude API's beta endpoint Add a Telemetry Destination Workspace. It returns a `BetaTelemetryDestinationWorkspace` object, which stands for one workspace on the workspace list of a telemetry destination (the target that spans are sent to). An example 200 response looks like this:

```json
{
  "created_at": "2019-12-27T18:11:19.117Z",
  "telemetry_destination_id": "telemetry_destination_id",
  "type": "telemetry_destination_workspace",
  "workspace_id": "workspace_id"
}
```

Fatima copies the four fields into her mock: `created_at`, `telemetry_destination_id`, `workspace_id`, and `type` with the value `"telemetry_destination_workspace"`. She leaves out `id`, since the entry doesn't have one.